# How to Go from a Sample Report to Auditing Your Own Site with Website Auditor

Website Auditor, a Claude marketplace plugin for AI-visibility checks and technical site audits, separates what can be tried without a key from what needs a subscription. These steps follow that division.

**1. Add the plugin.** The marketplace listing for Website Auditor has an "Add to Claude" button.

**2. Look at a sample first.** Call `get_sample_audit`. This tool needs no API key and no setup. It returns a complete sample report in the exact shape of a real audit, so the structure you see is the structure you would get for your own site.

**3. Subscribe if you want results for your own site.** Auditing your own site requires a Website Auditor subscription, which costs $10/month. Eligible new customers get a 7-day free trial. The trial does require a payment method, but no charge is made until the trial ends.

**4. Confirm where you stand.** The tool `check_upgrade_status` reports your standing, and it works with any valid key.

The requirements differ at each stage. The sample report asks for no key at all, the status check asks for a valid key, and an audit of your own site asks for a subscription. The free trial is offered only to new customers who are eligible for it.